Why would an agent stop again soon after someone resumed it on a self-hosted Claude Managed Agents server? Risk detection can pause agents automatically according to a rule, and this agent continues to meet that rule. As long as it does, the next risk detection check can pause the agent once more. The rule in question is the one under "Pause agents automatically".